**Why a combined search-and-book tool causes trouble**

Suppose an MCP server gave Claude one tool that both searched for meeting rooms and booked them. In chat with Manual mode on, Claude requests confirmation before tool use, and a person tired of approving searches might choose to always allow that tool. Doing so would let bookings through unconfirmed too. The other choice would be confirming each search. Developers sidestep both outcomes by keeping reading data and changing data in separate tools, for example `find_available_rooms` for searching and `book_room` for booking.